Two engineers at an online furniture shop each want Claude to skip its up-front reasoning. One runs a product-tagging call, has already timed it at `low` effort, and finds it still too slow. The other maintains an order-confirmation writer that was built and tested with no reasoning step, and the next test round is weeks away.

These are the two cases in which turning off thinking on Claude Platform fits. The first is a short task measured as too slow even at `low` effort. The second is code built and tested with no thinking, and it applies only until that code can be tested again. Both engineers set `thinking.type` in their Messages API requests to the value their model accepts: `"disabled"` on Claude Haiku 5.5, or `"between_tools"` on Claude Sonnet 5.5, each at `high` effort or lower. Someone who simply wants cheaper responses should lower effort instead.